**Does the hashtag skill in Mastodon Posts Skills - Automations.app stick to a short list of tags and stay away from scraping? That's what I heard.**

That matches the plugin's Claude marketplace listing. The skill is `mastodon-hashtag-discovery-plan`, and it is described as choosing a small, audience-relevant hashtag set. Beyond picking tags, it plans ethical organic discovery on Mastodon. Automations.app's listing names three practices that this planning does without: scraping accounts, manufacturing trends and overclaiming fediverse reach. The last of these refers to overstating how far content travels across the fediverse, the federated network that includes Mastodon servers. Scraping is therefore one of three stated exclusions, and the small tag set is tied to relevance for the audience.